If a Claude agent never calls an MCP server's tools after you defer them, check whether the request includes the tool search tool. In Anthropic's test on an earlier Claude model, a deferred toolset without tool search went unused in every run. Deferral is still worth having, since on that model it made runs with a public GitHub MCP server cheaper at equal accuracy. Pair tool search with this MCP connector setting, which defers the server's toolset:

```text
default_config: {defer_loading: true}
```